**Stopped early, with a change never taken out**

A user halts an eval-based Claude API latency search before one kept change has been removed from its result, so nobody knows how the result behaves without it. The report still says something about that change: it gives the ratio the change showed in its own measurement and marks the figure as such. Paying for another run merely to complete the page is ruled out. The figure occupies the spot where the hand-over of a measured latency search otherwise lists that change's share.